**Scheduled tasks moving to the cloud after a Claude Enterprise migration**

The cloud move is something Claude Desktop can do when an organization migrates from a cloud provider such as Amazon Bedrock to Claude Enterprise. It takes the user's scheduled tasks in the Claude tab that are switched on, including tasks brought over by the migration, and has them run in the Claude Enterprise organization in the cloud. The user must be able to run tasks in the cloud, for example because **Chat and Cowork unified** is on for them. An organization with the HIPAA configuration applied has none of its tasks moved.